The value-creation-plan skill in Anthropic's anthropics/financial-services repository tells Claude to record five items for every revenue growth lever, a lever being a way of raising revenue such as organic growth or add-on acquisitions. The items are the move from current state to target state, the revenue impact in dollars, the timeline to impact, the investment required and a confidence level. Confidence takes one of three values: high, medium or low.